The author of a tabletop campaign-notes app is about to patch the installed Claude gem by hand. The goal is to send one body field that has no keyword argument and then read one response field that has no accessor method.

The Anthropic Ruby SDK handles both without patching. Undocumented parameters can be sent to any endpoint through `request_options:`, and undocumented response properties are readable with square brackets:

```ruby
anthropic = Anthropic::Client.new
value = "example"
message = anthropic.messages.create(
  max_tokens: 1024,
  messages: [{role: "user", content: "Hello, Claude"}],
  model: :"claude-opus-5-6",
  request_options: {extra_body: {my_body_parameter: value}}
)

puts(message[:my_undocumented_property])
```

`extra_body` carries the outgoing field. The bracket lookup works because response objects give access to all fields, including unknown ones, with `obj[:prop]` syntax. Only trusted data belongs in `extra_` options, since their values override documented parameters that share the name.